**Q: Am I right that when instrument-data-to-allotrope uses its fallback parser instead of allotropy, the output is less complete?**

That's correct. In this skill from Anthropic's bio-research plugin (knowledge-work-plugins repository), the Tier 2 flexible fallback parser produces a simplified Allotrope Simple Model (ASM) structure. It does not generate a `calculated-data-aggregate-document`, the part of ASM output where derived values go, and it does not include full traceability.

To read a file, the fallback parser relies on three techniques: fuzzy matching of column names, extraction of units from headers, and extraction of metadata from the file structure. The skill's parsing strategy reserves Tier 2 for instruments that the allotropy library doesn't support, and native allotropy parsing (Tier 1) is always tried first.